**Self-hosted Claude Managed Agents**

Self-hosted Claude Managed Agents launched on November 12, 2026. It lets an organization run the whole Claude Managed Agents service on its own infrastructure, not only self-hosted sandboxes. The organization also stores agents, sessions, and session history on that infrastructure. Access is by request through the Anthropic account team.